Ravi added a second copy of his Model Context Protocol (MCP) server behind an ordinary load balancer, and requests began failing whenever they landed on the copy that hadn't greeted the client. His workaround pins each client to one machine.

The cause is the mandatory initialization handshake, which couples a client's session to the instance holding its state. The primary design decision of SEP-2575 ("Make MCP Stateless", Final, created 2025-06-18) is to remove that handshake and make stateless interaction the default. It follows a "pay as you go" principle: simple stateless features come by default, and stateful, long-lived connections appear only where required.

With self-contained requests, any server instance can handle any request, which enables straightforward horizontal scaling, improves resilience, and lowers implementation complexity for common cases. The change is backward-incompatible. SEP-2575 is a historical record; the current MCP specification is authoritative.